**Q: What do I lose if I turn on `skipWebFetchPreflight` in Claude Code, and can I still limit which sites Claude visits?**

You lose the WebFetch domain safety check. Normally the WebFetch tool sends each requested hostname to `api.anthropic.com` and checks it against a safety blocklist maintained by Anthropic before fetching. This setting disables that step:

```json
{
  "skipWebFetchPreflight": true
}
```

From then on, WebFetch attempts to retrieve any URL without consulting the blocklist. You can still limit its reach: combine the setting with `WebFetch` permission rules to restrict which domains Claude can reach. The setting is the opt-out on every model provider, including the Claude API, Amazon Bedrock and Microsoft Foundry.